Keeping a Messages API call inside a `limited` Claude Managed Agents cloud sandbox is still possible after the Claude API answers 400 because a fallback credit cannot be redeemed there: the request can be retried with the credit left off. Relocating the call outside the sandbox is the other remedy. Two tools spare the developer from handling the retry, since they resend without the credit on their own. Those tools are Claude Code and the Claude Agent SDK. Managed Agents itself is in beta, with the header `managed-agents-2026-04-01`.